Kenji manages paid social for an online bike shop. He wants to sort out whom to reach as new prospects, whom to show ads to again after a visit, and whom to leave out. At this point he is only planning, and he has no customer list ready to hand over.

He does not need to upload one to use `ppc-audience-segmentation`, a skill in the PPC & Paid Media Skills - Automations.app plugin on the Claude marketplace. As its maker, Automations.app, describes it, the skill plans compliant prospecting, retargeting, exclusions and audience tests without uploading lists. Prospecting covers his new audiences, retargeting covers returning visitors, and exclusions cover the people to omit. Audience tests round out the plan when he wants to compare one segment with another.